**Do I have to keep prompting a Managed Agents session after defining an outcome?**

My assumption was that the agent stalls unless I send it a message after every round of grading, so I was about to write a loop that says "continue." Is that needed?

**Answer:** No loop is needed. After you define an outcome in Claude Managed Agents (beta), meaning a target result plus a rubric for grading it, the agent proceeds by itself. It keeps iterating until it either succeeds or uses up its iterations. You are still allowed to send `user.message` events to that session when you want to direct the work in progress, but doing so is entirely optional.